Porting a Python prototype is the week's task at a library-locker manufacturer: the kiosk team writes C#, and the back office writes Java. Both need to know what to call each setting that attaches code to an agent run.

The settings belong to the `github_repository` resource of Claude Managed Agents (beta), which accepts five fields. Two are required: `type`, always `"github_repository"`, and `url`. Three are optional: `authorization_token`, `mount_path` and `checkout`.

The spellings change by SDK. Java and PHP write `authorizationToken` and `mountPath`. C# and Go write `Type`, `AuthorizationToken`, `MountPath` and `Checkout`. Those two languages part ways on the address field, which is `Url` in C# and `URL` in Go. The kiosk team therefore sets `Type` and `Url` at minimum, and the back office renames the prototype's `mount_path` to `mountPath`.